**I pulled my JSON schema out of the call and now import it from a file. Suddenly the compiler rejects `response.parsed_output.email`. Did I break something in the Claude TypeScript SDK?**

Nothing is broken. With `jsonSchemaOutputFormat()`, the structured outputs helper for plain JSON schemas, an imported or generated schema gives `parsed_output` the type `unknown`. Automatic inference happens when the schema is declared with `as const`:

```typescript
const format = jsonSchemaOutputFormat({
  type: "object",
  properties: { email: { type: "string" }, subscribed: { type: "boolean" } },
  required: ["email", "subscribed"],
  additionalProperties: false
} as const);
```

Pass that as `output_config.format` to `client.messages.parse()`, and `parsed_output` is typed `{ email: string; subscribed: boolean } | null`, so check for `null` before reading a field. If the schema has to stay imported, narrow the `unknown` value in your own code.